Tomasz maintains an agent with its own request loop and logging, and he wants to add desktop control without handing that loop over.

The beta computer toolset (`computer_toolset_20260801`) in the Anthropic TypeScript SDK works without the tool runner. His driver instance `desktop`, a subclass of `BetaAbstractComputerToolset20260801`, is sent as `desktop.toJSON()` in the `tools` of `client.beta.messages.create()`. In the reply, `message`, the computer calls are the `tool_use` blocks whose `toolset_name` equals `desktop.toolsetName`, and `desktop.toolResult(toolUse)` answers each one:

```ts
const content = 'Not executed: an earlier computer action in this turn failed.';
const results: Anthropic.Beta.BetaToolResultBlockParam[] = [];
for (const use of message.content) {
  if (use.type !== 'tool_use' || use.toolset_name !== desktop.toolsetName) continue;
  const { id: tool_use_id, toolset_name } = use;
  if (!results[results.length - 1]?.is_error) results.push(await desktop.toolResult(use));
  else results.push({ type: 'tool_result', tool_use_id, toolset_name, is_error: true, content });
}
```

A refused or failed action returns as a result with `is_error` set. From that point his loop must not run the turn's remaining computer actions, which the `else` branch enforces.